**Seats on the Claude Team plan**

A seat is the place that a member occupies on a Claude Team plan, and the plan offers two types. A Standard seat includes the base features, usage limits and access to Claude Code. A Premium seat includes everything in Standard and adds higher usage limits. Claude Code therefore comes with both types, and the reason to choose Premium is capacity.

Each organization holds a total seat allocation, which is the number of seats of each type that its plan includes. The two types can be mixed, so one plan might hold 30 Standard seats and 10 Premium seats. Inside that allocation, users can be assigned and reassigned as needs change. Premium seats suit power users who need more capacity, and the other members stay on Standard.

Two levels of permission govern this work. Only Owners and Primary Owners can purchase seats, and only they can open Organization settings > Billing. Changing which seat type a member holds is open to a wider group: Admins and above can do it in Organization settings > Members. An Admin can thus rearrange people among the existing seats but has to ask an Owner or Primary Owner when the allocation needs another seat.

Some organizations add users through JIT or SCIM provisioning. A user added by either method is automatically placed on the highest-available seat type, and an Admin or higher role can correct the placement afterward in Organization settings > Members. Enabling group mappings with JIT or SCIM provisions users directly to a specific seat type.